**Sizing a pipeline on Google Cloud: does Claude Opus 4.8 get the million-token window there, or is that only on Anthropic's direct API?**

It got the full window there too. Anthropic launched Claude Opus 4.8 (`claude-opus-4-8`) on May 28, 2026, and the model supported a 1M token context window by default on four platforms: the Claude API, Amazon Bedrock, Google Cloud, and Microsoft Foundry.

The other number for your sizing is output: the maximum was 128k output tokens. Anthropic introduced Claude Opus 4.8 as its most capable model on that date, and it shipped with the same set of tools and platform features as Claude Opus 4.7.